**Q: Heading to production on the Claude API. Is there a quick rule for choosing between workflows and agents?**

Ask whether the process is well defined. If it is, consider a workflow, a predefined series of calls to Claude. Workflows provide the reliability and predictability that most production applications need.

If the exact requirements can't be predetermined, consider an agent, where Claude gets a set of basic tools and plans how to use them. Agents fit unpredictable, varied user requests that call for creative problem-solving. Turning every support ticket into a summary and a category is a well-defined process, while an assistant that accepts open-ended requests is closer to agent territory. Where a workflow is possible, it is the recommended choice.